**Q: We already join Zoom meetings from our web app with the Meeting SDK. What changes for a webinar?**

Very little. The Zoom plugin for Claude, in Anthropic's knowledge-work-plugins repository, shows in its webinars reference that the Web SDK joins a webinar the same way as a meeting. You create the client, initialize it, and call `client.join()`. The webinar ID goes in `meetingNumber`, `userEmail` is required for registration, and `tk` carries the registrant token if the webinar requires registration.

```javascript
const client = ZoomMtgEmbedded.createClient();

await client.init({
  zoomAppRoot: document.getElementById('meetingSDKElement'),
  language: 'en-US',
});

await client.join({
  sdkKey: SDK_KEY,
  signature: signature,
  meetingNumber: webinarId,  // Webinar ID
  userName: 'Attendee Name',
  userEmail: 'attendee@example.com',  // Required for registration
  passWord: password,
  tk: registrantToken,  // If registration required
});
```